`ANTHROPIC_API_KEY` is the environment variable from which Anthropic's samples for the Claude Academy enrollments endpoint read their credential: an Enterprise Admin API key with the `read:academy` scope. Whoever has that key can read the email addresses and course records of the Claude Enterprise organization's members, so store it in a secrets manager. In the Python SDK sample, the client is created with no key in the code:

```python
client = anthropic.Anthropic()
```